After a day of test runs, a grant writer at a nonprofit wants to know what each one cost and what to tidy up before logging off.

In Claude Managed Agents, `GET /v1/sessions/:id` returns a session's `usage`. It reports input, output and cache tokens, `list_cost` in whole cents, and `active_seconds`. The CMA API reference in Anthropic's launch-your-agent skill advises reading it after each run.

If he scripts these checks, the rate limits are 300 creates per minute and 1,200 reads per minute per organization.

For cleanup, the reference advises archiving finished sessions and never leaving one in the `running` status. Archiving is a `POST` to the session's `/archive` path. It cannot be done while the session is running, so he interrupts any active session first.